**Q: I've been implementing MCP for a while and want to know exactly what "Stable" promises for an extension. Does it mean it never changes again?**

Not quite never. The guarantee for a Stable Model Context Protocol (MCP) extension is tied to the core protocol revision. Protocol changes to the extension are allowed only together with a new core protocol revision, so its behavior is fixed within a given revision. When a new core revision arrives, the extension may change with it, and the Extension Maintainer approves those changes.

Entry into Stable takes a second Extensions Track SEP, the kind of MCP proposal used for extension stage changes. The first such SEP is the one that admits an extension to Beta. OAuth Client Credentials, Enterprise-Managed Authorization and MCP Apps are examples of Stable extensions.